**When a claude-code-action job cannot meet a protection**

Skipping or weakening the workflow hardening check is ruled out by the CLAUDE.md of anthropics/claude-code-action, which also asks for minimal `permissions:` blocks and forbids printing tokens or environment variables in workflow logs. Some jobs may be unable to run on the egress-firewall runner or to pass `--permission-mode auto`. The accepted route is to record such a job, along with the reason, in the matching exemption table, and one placed in `EXEMPT_FROM_AUTO_MODE` may not set any permission mode. Those tables are in `.github/scripts/check_workflow_hardening.py`.